A city parks department's campsite-reservation agent keeps its partner logins with Claude Managed Agents. A Python script lists them without trouble, but the same lookup is now being rebuilt in a low-code automation tool that sends plain HTTP requests, where every header must be entered by hand.

The logins live in vaults, which are containers of secrets under `/v1/vaults`, and the Python SDK was adding the beta header automatically to `client.beta.vaults.*` calls. A raw request to any vault endpoint, the nested credential endpoints included, needs three things: `anthropic-beta: managed-agents-2026-04-01`, an `anthropic-version` header (for example `2026-10-21`), and an API key.

```
GET /v1/vaults/{vault_id}/credentials
anthropic-beta: managed-agents-2026-04-01
anthropic-version: 2026-10-21
Authorization: Bearer <key>
```

The key may go in an `x-api-key` header instead of `Authorization`. SDK releases that send version `2026-10-21` use the Bearer form.